Exporting Claude memory can be done directly in a chat. Ask Claude, "Write out your memories of me verbatim, exactly as they appear in your memory." Then copy the result and paste it into a local file on your computer. That file can serve as a backup, or you can bring its contents to another AI service. The chat method is an alternative to viewing memory in Settings, and it applies to both the new and the legacy memory experience.